A connection to api.devexpress.com comes with the DevExpress Office & PDF File API plugin, a Claude marketplace plugin of DevExpress Office File API skills for headless .NET document automation. The included item that makes this connection is called Dxdocs, and the marketplace listing shows it first among the plugin's contents, ahead of the individual skills.